Lena, who builds a homework-help tool, signed in to her staging workspace and selected it with an environment variable. Her requests still land elsewhere, and the terminal shows a note she has been scrolling past.

```bash
ANTHROPIC_PROFILE=staging ant models list
```

The likely cause is a credential left in her shell. For the `ant` CLI, `ANTHROPIC_API_KEY` or `ANTHROPIC_AUTH_TOKEN` in the environment takes precedence over profiles, the CLI's stored sign-ins. It beats the active profile, and it also beats one named by `ANTHROPIC_PROFILE`. API requests go out with the environment credential, and `ant` says so in a note written to stderr.

If the key is the culprit, she can clear it and check the result:

```bash
unset ANTHROPIC_API_KEY
ant auth status
```

The `(active)` rows reveal which credential source and workspace are now selected.